A product manager's slide has a row of boxes and arrows that all look the same, and he wants variety without straying from Anthropic's palette. The brand-guidelines skill in the GitHub repository anthropics/skills, which applies Anthropic's official colors and typography to artifacts, has a rule for shapes that are not text. Non-text shapes use the brand's accent colors, and the skill cycles through orange, blue and green. Those accents are Orange `#d97757`, Blue `#6a9bcc` and Green `#788c5d`. The stated purpose of the rotation is to maintain visual interest while staying on-brand. On the manager's slide, the boxes and arrows take turns among those three accent colors, so the row is no longer a single shade and every shape still carries an Anthropic color.